The Compliance API Security posture endpoint (`GET /v1/compliance/organizations/{organization_id}/security_posture`) ends no attestation when it is called. Each control entry in its response has an `attestation` field, holding the control's Security posture attestation or `null`. The call evaluates the controls and reports on them, and making that call is never what brings one of those attestations to an end.